**Briefing for Engineering Leaders: What Comes After the Pilot**

Anthropic's December 17, 2026 article "The path to an AI-native SDLC" has organizations fix one bottleneck with one team before widening the effort. Leaders face four matters once that pilot is live.

**Whether to expand.** Results are compared with the baseline taken earlier, and more teams join only if the speed target is met while reverts stay flat. The article's grid, read after 30 days live, gives a remedy for each miss. A faster pipeline with a higher revert rate needs tests for the missed bugs. A slower one with reverts not up calls for rechecking the bottleneck. Slower shipping together with more reverts sends the agent back to shadow mode, in which it assesses changes without taking action.

**What to standardize.** All teams should use the same intent format, review policy and approval gates. Inside those limits, teams choose how they work and propose changes to the standard. Private laptop setups should move into shared skills, plugins and managed settings so that the whole company can use what was learned.

**Who owns it.** The suggested owners of shared plugins are two or three engineers from different teams, who approve the content and keep it current. The minimum is one person with authority over settings and plugins. Managed settings can install the plugins for everyone.

**What to expect next.** A new bottleneck often appears once the first is cleared. The article cites Anthropic's Deputy CISO, who wrote that in his experience test and CI is the most painful bottleneck for engineering teams making this change.